**Let members create skills (Claude for Government)**

**Let members create skills** is an Integrations setting on the Claude for Government **Config** page that lets members create or upload skills of their own. It is on by default and applies to Claude Desktop 1.25927.0 or later and to Claude for Microsoft 365. In Claude Desktop, members use **Create a plugin** and **Upload plugin**, which add only skills while **Let members add their own plugins** is off. Skills that members already made keep working.